**Q: I'm new here and was told our team reaches Amazon Bedrock through a proxy. Can I sign in to Claude Code with our identity provider, and is there anything I need to set up first?**

Claude Code 2.1.336 added identity provider sign-in for an Amazon Bedrock proxy, for organizations in Anthropic's Enterprise Admin Console. The work is split between you and an admin. First, an admin has to register the `/gateway-sign-in/callback` address. Once that is done, you run this command in Claude Code:

```
/login
```

The admin's registration is the precondition, so check with your admin that `/gateway-sign-in/callback` has been registered before you try `/login` for the proxy.